A ferry operator's developer has built a web service that approves or rejects what staff send to Claude. To confirm that callers are genuine, he sketches a private token scheme of his own and wonders how to get Anthropic to send it.

He doesn't need one. The service is an AI security server for Inference hooks, a feature available only to Claude Enterprise organizations, and Anthropic signs its requests to that server according to the Standard Webhooks specification. Verification reads three headers:

- `webhook-id` identifies this delivery.
- `webhook-timestamp` gives the time at which the request was signed.
- `webhook-signature` holds one or more signatures.

The server uses the ID, the timestamp and the raw body, together with the organization's signing secret, to compute the signature it expects, then compares that with the header. The header names should be looked up case-insensitively.